Consider a chat application that sends full-resolution photos along with every earlier turn to the Claude API, until a request is rejected for size. Compressing or resizing the photos shrinks the payload, and so does cutting older turns from the history. Had the bulk come from one large document, dividing it into chunks would be the remedy. All three reduce input size, which is the fix for a 413 `request_too_large` error.